**Comparing Three Tool Groups in the Cloudinary Connector**

The Claude marketplace listing for the Cloudinary connector names 22 tools in all. Their range runs from asset upload, download, editing and deletion to listing, folders, asset relations, search and usage details. An asset here means a media item such as an image or a video. Three groups of those tools, sorted by what their names refer to, are set side by side below.

| Group | Tools | Count |
|---|---|---|
| Downloads and archives | `download-asset`, `download-asset-backup`, `generate-archive` | 3 |
| Lists and usage | `list-images`, `list-videos`, `list-files`, `list-tags`, `get-usage-details` | 5 |
| Folders | `create-folder`, `move-folder`, `delete-folder`, `search-folders` | 4 |

The download group is the smallest of the three. Two of its names begin with the same verb and differ in their object, an asset in one case and an asset backup in the other, while `generate-archive` is named for producing an archive.

In the second group, images, videos and files each have a list tool of their own. A fourth list tool, `list-tags`, is named for tags. The tool `get-usage-details` stands apart because its name concerns usage and mentions no kind of media.

Every folder tool pairs a different verb with the same object: create, move, delete and search. Three of them use the singular "folder," and `search-folders` uses the plural.

Between them, these groups hold 12 of the Cloudinary connector's 22 tools. The other ten are six asset tools, two asset search tools and two asset relation tools.